Structured outputs make Claude's response follow a JSON schema that the developer sends with the request. Among Claude Fable models, the feature is supported on `claude-fable-5-2`, `claude-fable-5-1` and `claude-fable-5`. Among Claude Mythos models, it is supported on `claude-mythos-5-2`, `claude-mythos-5-1`, `claude-mythos-5` and `claude-mythos-preview`. That makes seven supported model IDs across the two families.